**Scope reference: `billing:attribution`**

Requesting `billing:attribution` in Claude Platform OAuth asks a customer for a billing connection. That connection lets the app bill the customer's Claude organization for the Claude API requests that the customer directs the app to make. The `scope` parameter takes it in one of two forms:

```
billing:attribution
billing:attribution offline_access
```

An older scope, `org:billing_attribution`, is deprecated, and `billing:attribution` is the one to use. Claude Platform OAuth is a Beta Service, so its endpoints, parameters, and behavior can change, and it might not be suitable for production use.